**Questions and answers: what `drop_block_probe.py --json` keeps and leaves out**

`drop_block_probe.py` replays captured Claude API requests to test preserved thinking, the check that ties a `thinking` block's `signature` to the conversation before it on models such as Claude Fable 5.2 and Opus 5.5+. The probe sends the `thinking-binding-controls-2026-08-01` beta value and is first-party only, so it cannot replay captures from Amazon Bedrock or Google Cloud Vertex AI.

*Can I send the JSON output to someone else?*
Yes, after you have searched it for part of your API key or token. It contains request ids, statuses, entries, headers, digests, token counts and file names. Message content is absent.

*Why does a 400 in the JSON differ from the one on my screen?*
For the conversation check's own 400s, the probe never stores the server's line. It rebuilds the error's fixed form from the block path, the fixed clause and the first-changed-message diagnostic.

*Why does another failure show only a type and a field path?*
API validation messages can echo values from the request, so every error outside the conversation check is cut down to those two items. The terminal still prints the complete text.

*Could I redact the captures and share those instead?*
No. A capture is the conversation as the end users had it, and the check compares the bytes, so redaction breaks the measurement.

*What do I do with the captures, then?*
Store them outside the repository, or have version control ignore them. Never commit them, and never commit an eval set derived from them. Run the scripts on a machine that may hold that data, and delete the files when the work is finished.